**Comparison: The Two Query Skills in the Couchbase Plugin for Claude**

The Claude marketplace listing for the Couchbase plugin names several abilities: connecting to a live Couchbase cluster, exploring data, writing and running SQL++ queries, optimizing queries and GSI indexes, and designing data models. It says that these are grounded in the user's real cluster through the Couchbase MCP server. Two of the plugin's skills, which are task-specific components, deal with queries, and they differ in three ways.

**Starting point.** The `couchbase-natural-language-querying` skill begins with a data question asked in plain English. The `couchbase-query-optimizer` skill begins with a slow Couchbase SQL++ / N1QL query or a question about performance.

**Work performed.** The querying skill writes a SQL++ query that is read-only, and it bases that query on the schema, sample data and indexes of the live cluster. After writing the query, it runs it and hands back the results. The optimizer's job is diagnosis and tuning of slow queries.

**Typical subjects.** The querying skill handles questions about the data itself. The optimizer is intended for topics such as query performance, slow queries, EXPLAIN plans, IntersectScan and PrimaryScan. A user who wants to know why an index isn't being used is also asking an optimizer question.

A person who needs an answer from the cluster's data therefore wants `couchbase-natural-language-querying`, while a person whose existing query runs slowly wants `couchbase-query-optimizer`.